SEP-2577 (created 2026-04-14) gives Model Context Protocol (MCP) implementers an extended migration window for the deprecated Roots, Sampling and Logging features. Specification versions released within one year of the deprecating version keep the features, and each of those versions in turn supports them for one year after its own release. This second part is conditional: it assumes the one-year-per-version support policy that a separate SEP proposes. Full removal comes only after the window.